Higher time savings came from tailoring to more specific workflows, according to one of the founders of Crunched, an AI Excel analyst built on Claude. "Anthropic allowed us to be more specific in the workflows we tailor to, delivering higher time savings," said that founder, Michael Sakowski, who is quoted in Anthropic's customer case study on Crunched.